A university IT group runs an MCP tunnel in Claude Enterprise for its course-scheduling server. One administrator is halfway through swapping the tunnel's certificate authority (CA) for a new one. A colleague suggests saving a maintenance window by also switching, the same afternoon, how the server certificate gets issued.

The second job is a change of the tunnel's certificate option, and it can't begin while the first is open. Any CA replacement on the tunnel must be finished before the certificate option change starts. The group therefore completes the CA replacement first. Only afterward does it begin the option change, which means adding a second install that uses the new option, confirming that it passes the setup page's tool call test, and removing the first install.